A key policy condition, a label, or a tag: one of these three, chosen according to your key management service (KMS), ties your encryption key to your organization at Anthropic. The value it holds for customer-managed encryption keys (CMEK) is the Anthropic organization ID. Users of Claude Platform on AWS follow a different rule, since their key policy identifies the AWS account in place of that ID.